**Chat, comments or dragging things around: which one when, in Claude Design?**

Match the method to the size of the change. Chat is best for broad or structural work, new sections, and anything that needs explanation or context, such as "Add a settings panel on the right side." Inline comments, which you leave by clicking a spot on the canvas, fit targeted component-level requests like fixing a button or adjusting spacing. Editing directly on the canvas, where you drag, resize and align elements, handles quick visual and aesthetic changes.